**Am I right that a block in a Claude Tag Bundle isn't necessarily final, and some other Bundle could undo it?**

That's correct. A Bundle Domain is a rule on a Claude Tag Bundle that allows or blocks requests to hosts, created through the beta endpoint `POST /v1/organizations/claude_tag/bundles/{bundle_id}/domains`. When the rule is a block, a Bundle attached closer to the channel can override it. So if requests you blocked are still getting through in some channel, one thing to check is whether a Bundle attached nearer to that channel is overriding your block.